# Agent Skills: what the format is and where it came from

Agent Skills are a lightweight, open format for extending what an AI agent can do. An agent that supports the format gains new capabilities and expertise in a standardized way, because specialized knowledge and workflows are handed to it in a shape that it already knows how to read.

The format answers a specific gap. Agents have become increasingly capable, yet they often lack the context that real work depends on, and without that context their results are not reliable. An agent may be able to write a report in general while knowing nothing about how one particular team expects its reports to be prepared. Agent Skills close this gap by packaging procedural knowledge, together with context that is specific to a company, a team or a single user, into folders. These folders are portable and version-controlled, and agents load them on demand.

The unit of the format is small. A skill is, at its core, a folder that contains a file named `SKILL.md`. That file is the one required item in the folder, and everything else that a skill may carry is optional.

Anthropic originally developed the Agent Skills format and then released it as an open standard. A growing number of agent products have adopted it since. The standard accepts contributions from the broader ecosystem, and discussion takes place on GitHub, at github.com/agentskills/agentskills, and on Discord.